Priya is debugging a contract-summarizing script that calls Claude through the OpenAI-compatible endpoint, `POST /v1/chat/completions`. Her request set the thinking type to `enabled`, yet the OpenTelemetry trace shows `anthropic.thinking.type` as `adaptive`. She suspects that a colleague's middleware rewrote the request.

The Claude API itself can explain the mismatch. The OpenAI-compatible endpoint translates each request into a Messages API request, and `anthropic.thinking.type` is `adaptive` when the endpoint converts `enabled` to adaptive thinking.

The rule is general for the `anthropic.chat.completions.create` span. Four attributes have their own definitions there: `gen_ai.response.finish_reasons`, `anthropic.request.id`, `gen_ai.response.time_to_first_chunk` and `gen_ai.output.messages`. Other attributes that come from a field of the request or the response carry the Messages API value, which can differ from what Priya sent or received. She should read those attributes as describing the translated request and its response.